A family farm has just taken over a neighbor's land. The son who handles the office must add the new fields, the workers who stayed on, a barn and several suppliers to the farm's reference lists, and he wants to see which tools would let Claude add them.

In AGRI, the cloud farm-management platform, these lists are catalogs, and the agri-mcp.tcit.cl connector has seven create tools for catalog entries:

```
agri_create_cost_centers
agri_create_employees
agri_create_paddocks
agri_create_products
agri_create_providers
agri_create_task_types
agri_create_warehouses
```

For his job, `agri_create_paddocks` fits the fields, `agri_create_employees` the workers, `agri_create_warehouses` the barn and `agri_create_providers` the suppliers. The other three add cost centers, products and task types. He needs an AGRI account to use agri-mcp.tcit.cl, and the entries are created within his own tenant, under his permissions.